**Missing values on Path A**

Path A, the text-only route of the `rfq-to-quote` skill in Anthropic's Claude for Manufacturing plugin, forbids inventing what a written specification leaves out. A dimension the text does not give goes on the `unreadables` list and becomes a question to the customer, and a feature that cannot be built without it is not built. A missing tolerance is left null and also placed on `unreadables`. The plant's usual tolerance is not applied in its place, since without a drawing there is no general note to apply.